**Q: Is there a way to get one of my MCP tool's arguments to show up as an HTTP header on the request too?**

Yes. SEP-2243 lets a tool annotate an argument with `x-mcp-header`. The annotation asks a Streamable HTTP client to mirror that argument's value into an `Mcp-Param-*` request header.

You can check it in the MCP Inspector's Tools tab. When the annotation is valid, the tool's detail panel includes a "Mirrored request headers (SEP-2243)" section listing the mapping, for example `city -> Mcp-Param-City`. The test config `test-servers/configs/xmcpheader-modern-http.json` has a `get_weather` tool with that mapping, and on a modern (2026-07-28) connection the Network view shows the call carrying a header such as `mcp-param-city: Boston`. An invalid annotation gets the tool excluded instead.